**Q: I've got PDF.js text extraction working, and now I want to know where each piece of text sits on the page. I assume the items just have `x` and `y` properties I can read?**

Not in the pattern that Anthropic's pdf skill uses. Its REFERENCE.md, in the anthropics/skills repository, reads the position from each item's `transform` array: `item.transform[4]` is taken as x and `item.transform[5]` as y. Size comes from named properties, `item.width` and `item.height`. The items are those returned by `page.getTextContent()` in pdfjs-dist, the PDF.js package, and the example builds its own objects with `x` and `y` fields from them for advanced processing:

```javascript
const textContent = await page.getTextContent();
const textWithCoords = textContent.items.map(item => ({
    text: item.str,
    x: item.transform[4],
    y: item.transform[5],
    width: item.width,
    height: item.height
}));
```